A hand-kept lookup table in a hotel concierge backend maps each agent-related request to the opt-in string it should carry. Now that the team is adopting the Anthropic SDK, someone asks whether the table has to be ported.

For these calls it does not. Claude Managed Agents is in beta, and the SDK picks the beta header from the namespace of the method being called. Calls under `client.beta.agents`, `environments`, `sessions`, `vaults`, `deployments` and `deployment_runs` get `managed-agents-2026-04-01`. Calls under `client.beta.memory_stores` get `agent-memory-2026-07-22`.

Porting the table carelessly could do harm: adding `managed-agents-2026-04-01` to a memory store call puts both headers on the request, which returns a 400. One manual entry survives. A `client.beta.files.list` call filtered by `scope_id` needs `betas: ["managed-agents-2026-04-01"]` passed explicitly, because `client.beta.files` does not add it.